**Coordinate rescaling with Claude Sonnet 5.6**

Code that rescales point or bounding-box coordinates for Claude Sonnet 5.6 has to use that model's per-image limits: 2,576 pixels on the long edge and 4,784 visual tokens. The lower limits of Claude Sonnet 4.6, Claude Sonnet 4.5, Claude Sonnet 4 and Claude Haiku 4.5 were 1,568 pixels and 1,568 visual tokens. Leaving those older numbers in place can produce wrong coordinates, and no error is returned.